**Reference Table: Capture Rules for Local Sessions in the Compliance API**

A local session is one that a user runs on their own machine or in a Claude add-in, such as Cowork or Claude Code, while signed in with a Claude Enterprise account. The Compliance API's local session endpoints return session metadata and transcripts. The table shows how particular conditions change the result.

| Condition | What the Compliance API returns |
| --- | --- |
| Claude Code authenticated with a Claude Console Developer API key | The session is not captured. |
| Claude Code run through Amazon Bedrock, Google Cloud, or Microsoft Foundry | The session is not captured. |
| Zero data retention in effect for the session | The session is excluded. |
| HIPAA readiness enabled for the organization | Local session data for Cowork and Claude Code only, stored for 30 days. |
| Customer-managed encryption key in use and usable | Transcripts as usual. |
| Customer-managed encryption key cannot be used | Session metadata is still listed, and the messages endpoint returns 503 Service Unavailable in place of transcript content. |

The rows produce different symptoms. In the first three, there is no session to find. In the last, the session is visible in the list while its transcript is out of reach for as long as the key is unusable.

Two limits apply even to a session that is captured normally. Capture happens as requests reach the Claude API, so anything done on the device that never reaches the API leaves no trace in the transcript. Thinking blocks and tool definitions are left out of every transcript, which is also true of remote sessions in the cloud.